**Flag forwarding with an ad-hoc stdio target**

Flag forwarding in the MCP Inspector CLI client applies when the target is an ad-hoc stdio command, meaning a server command written positionally such as `node build/index.js`. Any flag the CLI doesn't define is passed on to that server command. If the flag looks like a misspelled Inspector option, the CLI still runs and prints a warning on stderr:

```
warning: --tool-agr was passed to the server; did you mean --tool-arg?
```